Authenticating a hosted shopping agent to your MCP server can follow either of two patterns: a service credential combined with a signed customer claim that your gateway verifies on every request, or a separate vault credential for each customer session. In both, the credential is registered in a Managed Agents vault and the server sits behind HTTPS. This guidance comes from the README of storefront-mcp-server in the `anthropics/commerce-agents` repository.